**Changing how tall a pane above the Claude Code prompt can grow**

A `Pane` that a Claude Code mod shows above the prompt has no fixed height: it expands along with the tree from the `ui.render` hook and stops at a maximum. The hook recognizes this case by `e.props.placement` being `'inline'` and reads the maximum from `bodyRows`. A mod that needs a different maximum asks for it through the `rows` field of `$.ui.open`.